# Listing the contents of a memory store on Amazon Bedrock

The beta Claude API on Amazon Bedrock includes a List Memories endpoint that reports which memories a single memory store holds. It is a `GET` request to `/anthropic/v1/memory_stores/{memory_store_id}/memories`. The one path parameter, `memory_store_id`, is a string of the form `memstore_...` that selects the store. Results arrive one page at a time.

Each response carries its page of results in an array named `data`. An entry in that array is one of two kinds. The first is a `memory` object. The second is a `memory_prefix` rollup marker, which groups deeper memories and appears only when the request sets the `depth` query parameter. The server chooses the order of the entries, and that order is stable.

A `memory` entry looks like this:

```json
{
  "id": "mem_011CZkZ9X2dpNyB6YbtxvB6e",
  "content_sha256": "ba7936d94c84d948a2232088f78228f175df6a8353b2d5bc9228eee5794a0024",
  "content_size_bytes": 28,
  "created_at": "2026-03-15T10:00:00Z",
  "memory_store_id": "memstore_01Wf3kQ8tZxB2mVr7HcJ4aNd",
  "memory_version_id": "memver_011CZkZBJq5dWxk9fVLNcPht",
  "path": "/preferences/formatting.md",
  "type": "memory",
  "updated_at": "2026-03-15T10:00:00Z",
  "content": null
}
```

Three identifiers are visible here, each with its own prefix: `mem_` for the memory, `memstore_` for its store and `memver_` for the memory version. The entry also has a `path`, a `type` of `"memory"`, two timestamps, `content_sha256` and `content_size_bytes`.

The `null` in `content` comes from the `view` query parameter. Its default, `basic`, leaves the content out of each memory. A request with `view=full` includes the content, and in that view a page holds no more than 20 items.